An engineering director at a furniture retailer wants store staff to propose software changes directly and asks what must be in place first. In Anthropic's AI-native SDLC playbook, the relevant play is capturing ideas as `intent.md`, a markdown proto-spec that an originator writes with Claude. Its prerequisites are listed as "None," meaning no other play has to be adopted before it. It does need three pieces of infrastructure. People who are not engineers need Claude access, through claude.ai or Cowork. The organization needs an agreed `intent.md` template. Finally, there must be a shared, version-controlled home for intent, and the product owner has to watch it, since that is where committed ideas get picked up. With those three in place, the director's store staff can start writing up their ideas.